Project security reviews (PSRs) at Anthropic can end in self-approval under one condition: Claude must deem the launch low enough risk. Deputy CISO Jason Clinton explained in his July 21, 2026 article that the security team allowed teams to approve their own project only once it had gained confidence that Claude, working in the automated PSR application, was accurate in assessing risk.